Deprecated and Retired are the two lifecycle statuses that Anthropic attaches to older Claude models: a deprecated model is retiring soon, and a retired one is no longer available. Both labels, and the dates beside them, describe the Claude API, Claude Platform on AWS, Microsoft Foundry and Claude Models on Google Cloud (Anthropic managed). Amazon Bedrock and Claude Models on Google Cloud (Google managed) follow schedules of their own. Claude Sonnet 4.5 shows the difference, since it was retired on Nov 30, 2026 and Bedrock's `bedrock-runtime` still serves it.